**`workspace_ids[]` on List Telemetry Destinations**

`workspace_ids[]` is an optional query parameter of `GET /v1/organizations/telemetry_destinations`, the beta Claude API endpoint that lists telemetry destinations. It takes an array of workspace IDs, which have the form `wrkspc_...`, and filters the result to destinations that cover at least one of those workspaces. A request can send at most 100 IDs, and it sends them under the name `workspace_ids[]`, brackets included.